**Q: My colleague says that once the clinical-trial-protocol skill finishes its foundation step, the protocol is basically signed off. True?**

No. In the anthropics/healthcare clinical-trial-protocol skill, the metadata file from Step 2, `waypoints/02_protocol_metadata.json`, marks the protocol as a draft and lists what is still outstanding:

```json
"notes": [
  "DRAFT for planning purposes",
  "Protocol foundation (Sections 1-6) completed",
  "Continue to Step 3 for intervention details",
  "Requires biostatistician review",
  "Requires IRB approval",
  "Requires FDA feedback",
  "Sponsor TBD items require completion"
]
```

A biostatistician still has to review it, the IRB has to approve it, FDA feedback is needed, and the sponsor must fill in its TBD items. The skill's README likewise says the output is preliminary and is not an official FDA or IRB determination or approval.